**Who uploads the CA when we supply it ourselves for an MCP tunnel, and which tokens does my deployment still need? Claude Enterprise, if that matters.**

Someone with the Owner or Primary Owner role adds the certificate authority (CA) in claude.ai. Because that person handles the step, the tunnel stack doesn't have to add the CA itself, which is the setup component's job under the setup token option. The result for a Claude Enterprise deployment on your own certificates is short: the stack needs a connect token, it needs no setup token, and it needs no access to `api.anthropic.com`. If you hold neither role, hand the CA you created to an Owner and have them add it.